Typed and untyped values can share one request body in the Anthropic Go SDK for the Claude API. First fill in whatever the params struct defines. Then call the method with the context, the params, and finally a request option for the field that has no typed counterpart. Using invented `Foo` types, the undocumented last name "Doe" is added by `option.WithJSONSet()`:

```go
params := FooNewParams{ID: "id_xxxx", Data: FooNewParamsData{FirstName: anthropic.String("John")}}
client.Foo.New(
	context.Background(),
	params,
	option.WithJSONSet("data.last_name", "Doe"),
)
```